**Availability of server-side fallback by API and platform**

Server-side fallback, which retries a refused request on another model within the same call, is offered on the Messages API and on no other API. Managed Agents doesn't have it, so a refused turn there must be handled by other means. The feature is in beta on both of its listed platforms, the Claude API and Claude Models on Google Cloud (Anthropic managed), and requests send the `server-side-fallback-2026-07-01` beta each time.